**Q: I only know Tidio as a live chat tool. That's how it began, right? And what is it now?**

Yes, Tidio started as a live chat solution when it was founded in 2015. Anthropic's customer story about the company describes how it then evolved into a comprehensive customer service platform focused on e-commerce. While scaling, Tidio observed that support teams spent enormous amounts of time answering the same questions. Those repetitive questions are part of what Lyro, Tidio's Claude-powered AI agent, now answers automatically, over live chat as well as email.